The Claude Code ROI guide by Kashyap Coimbatore Murali lists common infrastructure endpoints for sending Claude Code telemetry over OTLP, the export method set up with `OTEL_METRICS_EXPORTER=otlp`. It gives five:

- Local development: `http://localhost:4317`
- Kubernetes: `http://otel-collector.monitoring.svc.cluster.local:4317`
- AWS: your Application Load Balancer endpoint
- DataDog: `https://otlp.datadoghq.com`
- Honeycomb: `https://api.honeycomb.io:443`

The guide's own example configuration uses the first of these as the value of `OTEL_EXPORTER_OTLP_ENDPOINT`.